**Review notes: a rollout plan for SSH remote sessions in Claude Desktop on 3P**

The plan under review enables SSH remote sessions, in which the Claude Code engine runs on Linux development servers and Claude Desktop on third-party (3P), version 1.40609.0 or later, shows the session. Its configuration is this key in `/etc/claude-desktop/managed-settings.json`:

```json
{
  "sshHostAllowlist": ["*.dev.example.com"]
}
```

The plan adds: "The engine runs under its own account, so host permissions need no review."

**Comment 1: the account claim is wrong.** On a Linux or macOS host, the engine runs as the SSH user, and so does the remote server that starts it. Add a step that reviews that user's rights on each host, including `sudo` rules.

**Comment 2: the review has to cover child processes.** The shell commands and MCP servers that the engine starts on the host also start as the SSH user. If the host holds an AWS profile, an Azure CLI sign-in, or Google application default credentials, then commands, hooks, and local MCP servers may be able to use them, even where the engine doesn't use them for model requests.

**Comment 3: plugin hooks are missing.** Administrators can control plugin hooks on the host. State what the team wants for these servers.

**Comment 4: file downloads are missing.** The `remoteFileDownloads` setting limits file downloads. Record whether the rollout uses it.

**Comment 5: the wildcard needs a check.** Confirm that every host under `*.dev.example.com` is trusted. Enabling the feature sends the inference credential to the hosts that users connect to, unless the credential is one that stays on the device.